`oncall-init`, the setup skill of the claude-tag-oncall plugin for @Claude in Slack, offers teams a way to customize the plugin through their own runbook doc or repo. When it reaches one that carries standing instructions, such as a CLAUDE.md or a doc laying out the team's investigation process or report formats, it asks whether to import them. On a yes, every investigation reads that doc first, and its process and format instructions override the skills' built-in defaults, report templates included. Safety rules are never overridable.